**Interview practice: custom tools and permissions with Claude Managed Agents async tools**

*Prompt.* A session was created with `async_tools={"type": "enabled"}`. Explain what the client can observe and when it may run a tool.

*Model answer.* The agent reaches its tools through scripts that it writes, and those scripts run on Anthropic's servers. They are invisible in the event stream. The client works from the ordinary events of each call that runs, and in particular from the `evaluated_permission` field of tool-use events.

For a custom tool, which the client's code executes, there are two moments at which work may begin. One is the arrival of an `agent.custom_tool_use` event marked `allow`. The other applies to a call marked `ask` that the client allowed, and it is the moment when the server echoes the confirmation. A call marked `deny` has no such moment and is not run.

*Follow-up: does a client with no custom tools need approval logic?* It can. An `ask` may appear on any tool-use event, and the client has to allow or deny that call on arrival, without waiting for an idle.

*Follow-up: can the team ship the sample loop unchanged?* "Reference: Custom Tool Loop" in the Python and TypeScript READMEs works with async tools. It keeps no record of started calls or of results, however. A read-only lookup that is safe to repeat can use it as it is. A tool that sends a payment needs that record added.

*Common weak answer.* Starting the tool immediately after sending the confirmation skips the server's echo.